A restaurant-ordering startup uploads each partner's menu so Claude can answer diners' questions. Menus change every season, and the outdated versions keep accumulating. That is expected with the Claude Files API, which stores uploads for Messages API requests: files persist until deleted or until their optional expiry, and an organization has 1 TB of total storage. To remove an old menu with the Anthropic Python SDK, pass its ID string to `client.files.delete`.

```python
import anthropic

client = anthropic.Anthropic()

client.files.delete("file_011CNha8iCJcU1wXNR6q4V8w")
```

The argument is the file's ID, the `id` value on the object that `client.files.upload` returned, so the app should save that ID with each menu. Deleting costs nothing. Use SDK 0.124.0 or later and call `client.files` without a beta header. The Files API is not available on Amazon Bedrock or Google Vertex AI.